An operations lead at an ad agency keeps an internal catalog of the software her team uses. A media buyer has asked for a Claude plugin that reads Meta ad data, and she wants its exact list of tools, the named functions it gives Claude, for her records.

The plugin is Motion Creative Analytics, and its Claude marketplace page lists 14 tools:

- `get_auth_context`
- `get_creative_insights`
- `get_demographic_breakdown`
- `get_workspace_brand`
- `get_workspace_competitors`
- `search_brands`
- `get_brand_by_domain`
- `get_inspo_brand_context`
- `get_inspo_creatives`
- `get_creative_summary`
- `get_creative_transcript`
- `get_glossary_values`
- `get_reports`
- `submit_feedback`

Twelve of the names begin with `get_`; the two exceptions are `search_brands` and `submit_feedback`. Motion describes the plugin as connecting Claude to Meta ad data for creative analysis and competitor ad library research, so she files the list under that purpose.